**Why plant data needs join keys: the data-consolidate skill**

Claude for Manufacturing is a plugin in the GitHub repository anthropics/claude-plugins-official, published as a reference implementation that is not actively maintained. Its data-consolidate skill includes a reference file, `join-keys.md`, which tells Claude to load it before joining anything.

The file starts from an observation about factories. A plant does not have one database. It has five to eight systems, bought at different times by different departments, so one physical thing carries a different identifier in each. The file illustrates this with a single example part:

| Where | How it appears |
|---|---|
| ERP (enterprise resource planning) item master | `PN-4471-B` |
| MES (manufacturing execution system) production export | `4471B` |
| Quality inspection export | `4471-B Rev 2` |
| Maintenance spares list | `Bracket, Upper, 4471` |

All four entries name the same part. The first three can be joined, while the spares list, which uses a descriptive name, cannot. None of them match as written.

The consolidated dataset hangs off six join keys, identifiers that should be common across systems: part number, production work order number, sales order number, lot/batch number, asset ID, and supplier ID/vendor number.

Each key has a source of truth, the system treated as its reference, and that system sets the direction of normalization. When two sides disagree on a key's shape, the file directs Claude to normalize toward the source of truth and not toward the side with more rows. For part numbers the ERP item master remains the reference even when the MES export has ten times the volume.